While reviewing rendered manifests for a weather-alert app, an engineer spots a second ServiceAccount next to the setup one. He had also planned a calendar reminder to renew the server certificate, and he wonders whether the second account needs Anthropic permissions.

Neither job is necessary. With programmatic access, the Anthropic Helm chart for MCP tunnels on Claude Platform (research preview) runs a daily CronJob that renews the server certificate as needed. The CronJob has a separate ServiceAccount, whose name also derives from Helm's `fullname`. It renews the certificate locally and does not call the Tunnels API, so all it needs is Kubernetes RBAC, which the chart grants. The Workload Identity Federation rule, through which the chart's setup component authenticates, does not have to cover the CronJob's account.